**Replacing the saved token when a Claude Code watch can't see checks or comments**

A saved token that needs replacing can keep Claude from seeing checks and comments on a GitLab, Bitbucket, or Azure DevOps pull request or merge request. It can surface as `/ship` starts, or later while Claude follows the pull request in what Claude Code calls a watch. The instructions for a new token appear below the message, and `/steward` shows them if you need them again. Once the token is replaced, run the original `/ship` or `/steward` command once more. The wordings that call for this fix are `rejected your token`, `rejected your sign-in`, `refused access to this repository`, `refused git's saved`, and `refused your saved sign-in`.